**Q: My understanding is that reports from the earnings-analysis skill in anthropics/financial-services are meant to read formally, with no casual phrasing. Is that actually written down?**

It is. The skill, which belongs to the earnings-reviewer plugin in Anthropic's repository, has a writing style checklist in its best-practices reference, and four items there sit under "Professional Standards". An earnings update has to maintain an institutional tone and contain no informal language. It must also use consistent terminology throughout the report and proper financial notation. These items are among those to be verified before the earnings update is delivered.